**Q: Total beginner here. I assumed `query()` in the TypeScript Agent SDK gives me a promise with the final answer. What does it actually return?**

It returns a `Query` object, which is an async generator and not a single promised answer. The declaration begins `interface Query extends AsyncGenerator<SDKMessage, void>`, so you iterate over it and receive `SDKMessage` values:

```typescript
import { query } from "@anthropic-ai/claude-agent-sdk";

const q = query({ prompt: "Hello", options: {} });

for await (const message of q) {
  console.log(message);
}
```

The same object also exposes methods for controlling and inspecting the session, such as `interrupt()`, `setModel()`, `supportedModels()`, `mcpServerStatus()` and `close()`. Keep a reference to it, as with `q` above, if you plan to call them. Some methods, including `interrupt()` and `setModel()`, are only available in streaming input mode.